**New to this. Where does the environment key go in a Python self-hosted worker: the client or the worker?**

Both. For Claude Managed Agents (beta), your code reads the key and the environment ID through `os.environ`. The key then goes to `AsyncAnthropic` as `auth_token` and to `EnvironmentWorker` as `environment_key`:

```python
import asyncio
import contextlib
import os
import signal
from anthropic import AsyncAnthropic
from anthropic.lib.environments import EnvironmentWorker


async def main() -> None:
    environment_key = os.environ["ANTHROPIC_ENVIRONMENT_KEY"]
    environment_id = os.environ["ANTHROPIC_ENVIRONMENT_ID"]
    async with AsyncAnthropic(auth_token=environment_key) as client:
        worker = EnvironmentWorker(
            client,
            environment_id=environment_id,
            environment_key=environment_key,
        )
        task = asyncio.create_task(worker.run())
        loop = asyncio.get_running_loop()
        for signum in (signal.SIGINT, signal.SIGTERM):
            loop.add_signal_handler(signum, task.cancel)
        with contextlib.suppress(asyncio.CancelledError):
            await task


asyncio.run(main())
```

The remaining lines handle shutdown, because `run()` continues indefinitely. `asyncio.create_task` wraps it in a task, `SIGINT` and `SIGTERM` each trigger `task.cancel`, and `contextlib.suppress` absorbs the resulting `asyncio.CancelledError` while the task is awaited.